**I turned on citations in the Claude API and my answer now arrives in pieces, some with no citation at all. Is something broken?**

That is the expected shape. With citations enabled, the Claude API divides the answer into several text content blocks. A block that states a claim supported by the document has a `citations` array, and a block of connecting text has none.

The Claude Cookbook's Citations notebook shows a response about Amazon's 2023 shareholder letter that begins with this uncited block:

```json
{
  "type": "text",
  "text": "According to the letter, "
}
```

The next block holds the statement that revenue grew 12% from $514B to $575B, and it carries the citation to the PDF. Read the blocks in order to get the full answer, and don't expect citations on each one.